**We return the status line setting from our bootstrap server, and it isn't taking effect until users click approve. Bug?**

That is intended. In Claude Desktop on 3P, `sessionStatusLine` (since 4.4212.0), which runs a program on the user's device and shows its output above the message box, is a consent-required key. A value delivered by a bootstrap server applies only after the user approves it, unless machine-scoped device management set that server's address. The `trustBootstrapDelivery` key overrides that default.

Other delivery routes skip the approval step. A value set in an MDM profile, in the local configuration file or in the Enterprise Admin Console needs no approval.